Clara's bookkeeping tool asks Claude to summarize a folder of invoices, then scrapes the vendor and total out of the reply with regular expressions. The scraper breaks whenever the wording shifts.

Structured outputs in the Python Agent SDK fit her need. The `output_format` field of `ClaudeAgentOptions` (`dict[str, Any] | None`, default `None`) sets the format for structured responses, for example `{"type": "json_schema", "schema": {...}}`, where `schema` holds a JSON Schema describing the shape she wants.

```python
from claude_agent_sdk import ClaudeAgentOptions

options = ClaudeAgentOptions(
    output_format={
        "type": "json_schema",
        "schema": {
            "type": "object",
            "properties": {
                "vendor": {"type": "string"},
                "total": {"type": "number"},
            },
            "required": ["vendor", "total"],
        },
    }
)
```

Clara passes these options to `query()` and describes the fields in the schema instead of matching patterns in prose.